One test input for a Claude-powered README generator contains an install snippet. In the markdown file prepared for review, the block ends early and the rest of the case renders as ordinary formatting.

The cause is a line of backticks inside the case's own text, which closes the code fence around it. The `/claude-api build-eval` workflow puts each eval input (an example that the app is run and graded on) in a fenced block, and requires that the fence be longer than any run of backticks in that text. Text containing three backticks needs a fence of at least four:

`````markdown
## readme-07

````
Write a README. Install step:
```
make install
```
````
`````

The developer finds the longest backtick run in each case and makes that case's fence longer than it.